**Moving from AWS KMS to Google Cloud KMS with a key already attached**

*Q: We're consolidating on Google Cloud. One Claude Platform workspace uses an AWS KMS key as its customer-managed key. How do I repoint it? And does routine rotation hit the same rules?*

You can't repoint it. Once a customer-managed key is attached to a workspace, it stays: you can't detach it or replace it with another key. On Claude Platform, the way to use your Google Cloud KMS key is to create a new workspace for it. The existing workspace also can't switch to **Legacy ZDR**.

Rotation is a different case. Rotating the key material within the same key is supported, since the workspace keeps the key it was given.